A code-review service shows users a size estimate before each run. After the developer added a stronger consulting model, the estimate no longer covered everything billed.

The cause is how token counting treats the Claude advisor tool (beta, type `advisor_20260301`, header `advisor-tool-2026-03-01`), which lets an executor model consult an advisor model mid-generation. Counting a request that includes this tool returns only the executor's first-iteration input tokens. The advisor's input is absent from the number.

A second count gives a rough advisor estimate: send the same messages with `model` set to the advisor model, for example `claude-opus-5-6`. The call differs by interface:

- HTTP: `POST /v1/messages/count_tokens`
- Python: `client.beta.messages.count_tokens()`
- TypeScript: `client.beta.messages.countTokens()`
- CLI: `ant beta:messages count-tokens`

The result is approximate. After the run, `usage.iterations` in the response holds the full per-iteration breakdown.